**What was Lindy trying to build, and why was picking an AI model hard for them?**

Luiz Scheidegger, Head of Engineering at the AI agent platform Lindy, put the goal this way in Anthropic's case study: "The vision has always been to build an AI employee that provides both maximum capability and maximum ease of use." The difficulty lay in finding a model good enough to run such agents. It had to let them handle ambiguous tasks, make complex tool calls and communicate naturally, and it had to do so while maintaining the reliability that enterprise customers demand. Lindy went on to choose Claude as its default model.